# Runbook: showing colleagues the self-hosted Claude Managed Agents console

Use this runbook when a session already exists on the Docker Compose development stack and you want to display it in a browser. The console cannot be used without single sign-on (SSO), so the release includes a mock sign-in provider for trials.

**Before you begin**

- Confirm that nothing on the machine is using port 8080.
- Confirm that the stack contains only throwaway data. The mock provider hands an administrator's token to whoever reaches it.
- Know who can reach it. On Docker Desktop, the sandbox containers that run agent tools can. With some Docker Engine releases before 28.3.3, machines on your network can as well.

**Restart with the provider**

Work in the terminal reserved for `docker compose`, not the one where you exported variables for the `ant` CLI:

```bash
export COMPOSE_FILE=docker-compose.yml:docker-compose.oidc.yml
docker compose up --build -d
```

If you open another terminal for Compose later, enter the `export` line there too.

**Sign in and find the session**

1. Open `http://127.0.0.1:8400/` in a browser on the machine that hosts the stack.
2. Click **Continue with SSO**.
3. Pick **alice**, who is the demo administrator.
4. Choose **Sessions** from the sidebar, then the session that you want to show.

The session page refreshes its content as the agent makes progress, and it also lets you send the agent a message.

**If a server setting has to change during the demo**

While the mock provider is part of the stack, `compose.config.oidc.yaml` is the file to edit. Leave `compose.config.yaml` alone. After saving, restart the server container:

```bash
docker compose restart cma-server
```